**Sending your own citable chunks in a Claude API request**

To hand Claude text that you have chunked yourself and get citations back, build a block with `"type": "document"`, set the type inside `source` to `"content"`, and list your text blocks under the source's `content` key. Add a title and enable citations. This Python function wraps one article that way:

```python
def make_document(title, body):
    return {
        "type": "document",
        "source": {"type": "content", "content": [{"type": "text", "text": body}]},
        "title": title,
        "citations": {"enabled": True},
    }
```

The result is called a custom content document. A plain text document uses the source type `"text"` instead.